The saas-msa-review skill is a reference skill in the commercial-legal plugin, also called the Commercial Counsel plugin, in Anthropic's GitHub repository anthropics/claude-for-legal. It guides the review of SaaS (software as a service) subscription agreements. Its attention goes to the five areas that matter most in subscription deals: auto-renewal mechanics, price escalation, data portability, uptime SLAs (service level agreements) and subprocessor rights.